**Q: We've got the Team Chat bot working on a laptop through ngrok, and my lead asked where it could live long term. Which hosts does the Zoom plugin suggest?**

The Zoom plugin's chatbot setup example names five cloud options for deploying a Zoom Team Chat bot: Heroku, AWS Lambda, Google Cloud Run, Digital Ocean App Platform and Vercel. The Vercel entry carries a qualifier, "with serverless functions." The plugin is partner-built and lives in Anthropic's knowledge-work-plugins repository, and this example belongs to its team-chat skill.

The list is unranked, so the example doesn't recommend one host over another. It does attach requirements to cloud deployment: an HTTPS endpoint, a publicly accessible URL, and an updated Bot Endpoint URL in Zoom Marketplace.